**Briefing: what stands between a prototype agent and production**

Anthropic's Applied AI team works at the intersection of product, research and the customers building on Claude. It reports seeing one pattern repeatedly: infrastructure is what separates a prototype from a production agent. Beyond a good prompt, an agent needs a place to run the code it writes, credentials to reach data, observable sessions and infrastructure that scales with usage. Too often, the team says, development cycles are burned on security, state management, permissioning and harness tuning.

**Six challenges that remain even with a harness** (the loop and machinery that run the model as an agent):

1. *Hosting and scaling:* where the agent runs, how long a process can stay alive, and what scales it.
2. *Session management:* where history and progress live, and whether an interrupted run can resume.
3. *Filesystem management:* where the workspace comes from and what happens to it between runs.
4. *Execution isolation:* the blast radius if the code Claude writes is wrong.
5. *Credentials:* granting access to systems without exposing proprietary information to generated code.
6. *Observability:* reconstructing every step of an autonomous run.

**What the Claude Agent SDK covers.** Many of these elements come through Claude Code's machinery. The agent works in a real filesystem, session state persists locally or on external storage, and observability data can be exported through OpenTelemetry to a team's existing monitoring stack.

**A shared root cause.** The team attributes several hurdles to harnesses often running in the same container as their filesystem. That container must start before Claude can think, the agent and its code execution live beside credentials, and a dead container means a dead run.